**I've done SEO for years and mostly care about audits and link data. Am I correct that OpenSEO for Claude has just one audit tool and one backlink tool?**

No, it has more than that. The OpenSEO plugin in the Claude marketplace lists three site audit tools: `get_audit_issues`, `get_audit_pages` and `get_audit_status`, whose names point to an audit's issues, its pages and its status. For backlinks, it lists two tools: `get_backlinks_overview` and `get_backlinks_profile`. Site audits and backlinks are both among the tasks that OpenSEO's listing names in its description, next to keyword research and competitor research.